**Two ways to give a Bedrock agent a folder of skills**

A Managed Agents agent on Amazon Bedrock can get a skills folder from S3 or from a path in the sandbox. The S3 form is `s3_mount`, where `region` gives the bucket's AWS Region (for example `us-east-1`) alongside `s3_uri` and `mount_path`, all three optional. The path form is `sandbox_path`. Both are optional attributes of a `skills` entry in the Anthropic Terraform provider's `anthropic_beta_bedrock_agent` resource.

```terraform
skills = [{ sandbox_path = { path = "/workspace/skills" } }]
```